To learn how frequently members of a Claude Enterprise organization use a given plugin or skill, an administrator turns to the Analytics APIs, not the Plugins API. A related case is an Anthropic-published plugin that never shows up when listing plugins through the Plugins API. That absence is expected, because such plugins are not inventoried, and their usage data comes from the Analytics APIs.